An infringement triage memo is privileged if the work-product header placed at its top applies, and Claude is not to quote such output to counterparties. The privilege statement is conditional on that header. This restriction appears in the list of exclusions of the infringement-triage skill, which is part of the ip-legal (IP Counsel) plugin in Anthropic's claude-for-legal repository.